Fatima, a landscape designer, switches Claude to ask-first behavior on her desktop with one click. On her Android phone she can't find the same button, and she wants Claude to check with her there too before it uses her connected services.

The setting is the permission mode, which, if the message box has it, is either **Manual** or **Auto** for the whole conversation. In **Manual**, Claude asks before using a connector tool set to **Needs approval**. It sits in a different place on each platform:

- **claude.ai and the Claude desktop app**: select the message box button that shows the current mode, **Manual** or **Auto**, to open the **Permission mode** menu.
- **Claude for iOS and Android**: select **+**. The **Permission** row shows the current mode. Select the row, then **Manually approve** for Manual or **Automatically approve** for Auto.

On her phone, Fatima picks **Manually approve**.